A school district's technology coordinator wants a nightly job that reads how the district's Zoom account is configured and, when something has drifted from the agreed setup, changes it back. He needs the permission names for both halves of the job.

According to the granular OAuth scopes reference in the partner-built Zoom plugin of Anthropic's knowledge-work-plugins repository, reading and changing are separate endpoints with separate scopes, the permission strings Zoom ties to API calls. "Get account settings" uses `account:read:settings:admin` or `account:read:settings:master`. "Update account settings" uses `account:update:settings:admin` or `account:update:settings:master`. Neither endpoint lists a scope without a suffix. Each endpoint also appears in a second row that shows only its `:master` scope. His job therefore takes one `account:read:settings` scope for the check and one `account:update:settings` scope for the correction.